A student whose state is moving to the newer version of the bar exam asks for multiple-choice practice and worries about spending weeks on the wrong style of question.

For anyone sitting the NextGen Bar Exam, the `bar-prep-questions` skill in the law-student plugin of Anthropic's claude-for-legal repository tells Claude to generate NextGen-style questions rather than classic MBE (Multistate Bar Examination) questions, and to say so. The reason is that NextGen replaces the MBE with its own integrated question sets. NextGen-style means integrated foundational concepts across subjects, with some shorter scenarios that have selected-response answers.

Claude uses the student's NCBE-listed subject outline as the universe of subjects to draw from. For format, it refers the student to released NextGen sample questions on the NCBE site as the current authoritative format and mimics their structure.